Dev is the Primary Owner of a small game studio's Team plan. He has heard that he can restrict which extensions his artists install in Claude Desktop, but he can't find the switch.

The setting he wants is the desktop extension allowlist, which is off by default and available to Owners and Primary Owners of Team and Enterprise plans. To turn it on:

1. Open Claude Desktop.
2. Click your initials or name in the lower left corner.
3. Go to Organization settings > Connectors.
4. Switch to the "Desktop" tab.
5. Toggle Allowlist on.

Enterprise policy controls already configured at the user-machine level override the in-app allowlist, so Dev should confirm that `isDesktopExtensionDirectoryEnabled` and `isDesktopExtensionEnabled` aren't set to "false".